**I administer Claude Code for a team. How do I make my domain list the only one the sandbox trusts, and will that also restrict `WebFetch`?**

Use `sandbox.network.allowManagedDomainsOnly`, a Boolean that defaults to `false` and can be set only in managed settings, the ones your organization deploys. Setting it to `true` locks the sandbox's network allowlist. The sandbox then honors only managed allow entries, such as `allowedDomains` and `WebFetch(domain:...)` allow rules, and it blocks a non-allowed domain automatically.

On your second point, the `WebFetch` tool doesn't read this key by default, so its own permission rules still apply. Denied domains also keep merging from every settings source the session loads.